**Q: The Metabase plugin in the Claude Marketplace only has search and query tools, with nothing for creating things in Metabase. Correct?**

No, two of its tools have names that begin with "create": `create_question` and `create_dashboard`. The Metabase listing in the Claude Marketplace provides 11 tools in all. Besides those two, there is `search`; two tools named for tables, `get_table` and `get_table_field_values`; two named for metrics, `get_metric` and `get_metric_field_values`; and four named for queries, `construct_query`, `execute_query`, `query` and `visualize_query`. The listing's summary mentions searching tables and metrics, exploring field values, and constructing or running queries, so the two create tools are easy to miss unless you read the tool list.